**Running an organization's mods ahead of user-installed mods**

An administrator who wants the mods from the organization's managed plugins to run ahead of any mod a user installs in Claude Code can write an ordered list of plugin IDs. The sequence in the list is the sequence in which they run. Setting such a list in managed settings keeps the built-in guard only if `sec-default@builtin` appears among the entries, so include it. The settings key that takes this list is `prependPlugins`.